**Design in Claude Desktop and Slides in Claude Desktop**

**Design in Claude Desktop** and **Slides in Claude Desktop** are two settings on the Claude for Government Config page. Release 2026.11.17.1 added them in beta, and both are off by default. They let members make designs and slide decks with Claude, so members don't have these capabilities until the settings are turned on.